Everyone at a travel booking company has a theory about why releases are slow. The developers blame reviews, the reviewers blame approvals, and the release manager has to decide what to fix first. He needs a way to find out where work actually gets stuck.

One lesson in Anthropic's on-demand webinar "From Claude Code to an AI-native SDLC" addresses this. It teaches how to find an organization's real bottleneck by mapping one change from idea to production. The unit of study is a single change, followed over that whole span of the software development lifecycle (SDLC). The webinar's premise explains why the map extends past the writing of code: even when engineers already use Claude Code, faster code still waits on review queues, change boards and release windows. Anthropic's Applied AI team presents the session.